Claude Opus 5.5 costs $4 for input and $20 for output per million tokens (MTok), which makes it a useful reference point for other Claude models. Claude Fable 5.2 is twice that, at $8 / $40. Claude Sonnet 5.6 is half, at $2 / $10. Claude Haiku 5.5 starts from $0.10 / $0.50. These are base prices, and all four models have a 1M-token context window and a 128K max output on the synchronous Messages API.